A help desk agent receives a ticket: a finance analyst's connector tool is restricted in Claude, and the analyst wants to know whether the company-wide rule or her team's role is responsible. The agent asks her to read out the message, hoping it names the cause.

It won't. In a Claude Enterprise organization, members with the "Custom" role can't tell which layer restricted a tool. The message reads the same whether the limit comes from the organization-wide tool policy, from a custom role grant, or from both.

Finding the cause takes a comparison on the admin side. Look at the tool's policy under Organization settings > Connectors, then at the grants on the Connectors tab for each role the analyst's groups give her, taking the most permissive one. The stricter of the policy and that grant is the limit she is hitting.